**Identifying who asked, and streaming from a noun**

A hook in a Claude Code mod, the extension code in a plugin, can find out which subagent or tool call is behind an event on a noun (a callable thing a mod provides) by reading `agentId` and `tool_use_id` from `next.origin`. To make a noun's method stream, its author declares it `async function*`; `{ signal }` goes to a second parameter provided that parameter has no default. Version 2.1.333 introduced both on November 30, 2026.